If a sandbox exclusion in Claude Code has no effect, check where it was written and what else is set. Exclusions from user, project, local, and managed files normally merge into a single list. Those in the project file `.claude/settings.json` and the local file `.claude/settings.local.json` are dropped when certain managed or `--settings` keys are set. Setting `CLAUDE_CODE_SUBPROCESS_ENV_SCRUB` to `1` goes further on Linux and WSL2, where no entry from any file counts. These are the scope rules of `sandbox.excludedCommands`.